A gateway that checks its own token in front of the Claude API needs two values from the caller, yet SDK clients for API version `2026-10-21` hold one credential. The token goes in `Authorization`, which the gateway must strip before it forwards, since the API expects a single credential on each request. C# v13 keeps `AuthToken` and adds the key through `ExtraHeaders`. Java v3 calls `putHeader` for each header. Go v2 pairs two options, placing the key in the `X-Api-Key` header:

```go
client := anthropic.NewClient(
	option.WithAuthToken(gatewayToken),
	option.WithHeader("X-Api-Key", apiKey),
)
```